**Q: I've been treating `input_tokens` in Claude Code telemetry as the total input for a request. Is it?**

It isn't. The count leaves out tokens that were read from or written to the prompt cache. That exclusion applies in each of these places:

* `input_tokens` on the `claude_code.llm_request` span
* `input_tokens` on the `api_request` event
* the `"input"` type of the `claude_code.token.usage` metric

The distinction matters if you follow the OpenTelemetry GenAI semantic conventions, which recommend an input total that does include cache reads and writes. To match that recommendation from a span or event, add `cache_read_tokens` and `cache_creation_tokens` to `input_tokens` instead of copying it over unchanged.